Halfway through month-end close, accountants at a landscaping firm discover that Claude lacks the invoicing connector in their Slack channel, where several conversations with it are underway. The developer plans to add the access by script, then post a message so that Claude learns about it.

Claude Tag does that notification itself. The connector belongs to a Bundle, a named set of access. After a Bundle is attached to a Slack channel or workspace, Claude Tag tells the running sessions there that their access changed. The developer only makes the attach call, which in Python is `client.beta.organization.claude_tag.bundles.targets.create`, with a channel target or a workspace target.

Editing a Bundle's instructions behaves differently: only sessions that start after the update get the new text. Both operations belong to the Claude Tag API, which is in beta and available to Claude Enterprise organizations only.